**I'm adding a Stop button that sends `user.interrupt`. What should the UI tell users to expect?**

**Answer:** For a Claude Managed Agents (beta) session, these statements are accurate:

- The model's response halts immediately.
- A tool call that was already executing can complete first, so one more action may still land.
- Whatever the agent did or sent earlier stays done; an interrupt reverses nothing.
- Workflow runs are not ended.

Afterward the session normally moves to `idle` and picks up again when you send your next message, so "paused" describes the result better than "terminated." The exception is an open workflow run, which can hold the session in `running`. To deal with that, follow up with a `user.message` asking the agent to stop its runs.